**`@anthropic-ai/claude-code` (npm package)**

`@anthropic-ai/claude-code` is the npm package that installs Claude Code globally on a machine:

```bash
npm install -g @anthropic-ai/claude-code@latest
```

The package requires Node.js 18 or later. An older Node.js version does not stop the install by default: npm prints an `EBADENGINE` warning and finishes anyway. Run the command without `sudo`. If `npm --version` prints a version starting with `12`, follow the "Fix an npm 12 install" procedure in the Claude Code docs instead of this command.